**Q: What organization analytics can I pull with the Anthropic Go SDK? Do those resources have Get or create methods, or just listing?**

Just listing. The beta analytics resources sit under `client.Beta.Organization.Analytics`, and they include `Summaries`, `Users`, `Apps.Chat.Projects`, `Projects`, `Connectors`, `Plugins`, `Skills`, `Artifacts`, `Usage`, `Cost`, `UsageReport`, `UserUsageReport` and `CostReport`. Every one of these has a single method, `List`, which sends a GET request to a path under /v1/organizations/analytics/.

The call shape is the same throughout: a context and a params value specific to that resource go in, and a page of results and an error come back. As one example, `client.Beta.Organization.Analytics.Skills.List` calls GET /v1/organizations/analytics/skills, and `client.Beta.Organization.Analytics.CostReport.List` calls GET /v1/organizations/analytics/cost_report.